**How portable are saved thinking blocks?**

*We archive full Claude responses, thinking blocks included, from a few model generations. Can they be reused anywhere, or are there limits I should know about?*

It depends on which model produced them. With Claude Sonnet 5.5, launched on September 28, 2026, thinking blocks were tied to the model and to the conversation. They also worked only in the account that produced them or in an account linked to it. If any other account sent one, the API dropped the block before the model saw it, and the request succeeded.

Blocks from earlier models were not affected by the account restriction, so the older part of your archive falls outside that rule.